A ferry-booking assistant on Claude sometimes quotes the wrong departure, and its eval log keeps only the final reply, so nobody can tell whether the timetable lookup or the answer went astray. The hill-climbing workflow in the Claude API skill (`/claude-api hillclimb`) saves the verbatim conversation for every case and every rep (repeated run) as `traces/<id>_rep<k>.json`. The file is a JSON list of `{role, content, thinking?, name?}` turns, and `role` is one of `system`, `user`, `assistant`, `tool_call` or `tool_result`:

```json
[ {"role": "system", "content": "You book ferry tickets."},
  {"role": "user", "content": "First sailing on Monday?"},
  {"role": "tool_call", "name": "timetable", "content": "Monday"},
  {"role": "tool_result", "name": "timetable", "content": "06:40, 09:15"},
  {"role": "assistant", "content": "The first sailing is at 06:40."} ]
```

The `thinking` and `name` fields are optional on each turn.